Stability classification in Claude API prompt caching decides where each input goes in the prompt. Content that never changes belongs early, before any breakpoint (a block marked with `cache_control`). Content that changes per session belongs after the global prefix and is cached per session. Content that changes per turn belongs at the end, after the last breakpoint. The layout follows from caching being a prefix match.